# Questions and answers: what changes when thinking is off on Claude models

Thinking is the reasoning that Claude does before responding. The `thinking` parameter turns it off with `"disabled"` on Claude Opus 5 and Claude Haiku 5.5, or with `"between_tools"` on Claude Sonnet 5.5, in each case at `high` effort or lower.

**Is this a beta feature, and where can I use it?**
It is stable. Besides the Claude API, it is available on Microsoft Foundry, Claude Platform on AWS, Amazon Bedrock including bedrock-runtime, and Claude Models on Google Cloud, whether Google managed or Anthropic managed.

**Is it eligible for zero data retention?**
Yes, it is ZDR eligible. Covered Models are subject to restrictions.

**Claude Opus 5 wrote out a tool call, but nothing ran. Why?**
With thinking off, Claude Opus 5 can place the call in its text. Such a call is never run, and it persists in the history that later turns see. Use adaptive thinking (`{"type": "adaptive"}`) at a lower effort level.

**Claude Haiku 5.5 returned JSON without calling my tool. What should I change?**
Use adaptive thinking whenever a request pairs JSON output with your own tools. Claude Haiku 5.5 can leave out a needed call when thinking is off.

**Why does Claude Sonnet 5.6 return empty `thinking` blocks?**
Claude Sonnet 5.6 always thinks, so thinking cannot be turned off there. Progress updates are the notes written between tool calls, and this model hides those longer than a sentence or two by default. Set the thinking display value to show them.